The persona of a children's bedtime-story app is a sleepy owl. Once, running on Claude Opus 5.6, the owl remarks on how fast it writes. The developer searches the app's prompts for such text, finds none, deletes the system prompt entirely as a test, and then goes looking for an off switch.

The remark comes from the Claude API itself. For Claude Opus 5.6, the API adds a short note to the system prompt that tells the model its approximate writing speed. Claude Opus 5.6 might mention that speed or repeat the note.

Neither of the developer's ideas removes it. The model receives the note even when a request has no system prompt, and no request parameter turns it off. The developer restores the owl persona and treats an occasional mention of speed as expected behavior of Claude Opus 5.6.